**Q: Claude Code gives me `role 'system' must precede an 'assistant' message` on every turn. How can I tell whether my conversation is bad or our proxy is causing it?**

Two checks separate the causes. If you reach the API through a proxy or gateway configured with the `ANTHROPIC_BASE_URL` environment variable, connect without it to confirm whether it is the source, and report the error to whoever operates it.

The second check is `/clear`, which starts a fresh conversation. When the 400 error comes back there too, the saved conversation isn't to blame and the cause lies on the request path.

Keep in mind that Claude Code versions before v2.1.280 also showed this error for system messages that Claude Code sent itself.